A developer at a concert venue wrote one giant prompt that asks Claude to sort incoming emails, draft replies, check the tone, and pass refund requests elsewhere. When the result is wrong, he can't tell which step failed.

He can learn better structures in "Agents and workflows," a section of the Claude Academy course "Building with the Claude API" that teaches architecture patterns for autonomous AI systems. It covers parallel execution (also called parallelization), operation chaining, conditional routing, and effective debugging strategies. In his case, routing relates to sending refund requests down their own path, chaining to drafting and then checking, and the debugging strategies to finding the failing step.

The course teaches designing both deterministic workflows and flexible agent systems, so he sees both approaches. It expects Python proficiency and is marked as retiring soon.